Kenji's overnight test run of an invoice-matching agent never finished. On one task Claude replied in prose without calling a tool, and his script kept asking again. He also has no rule for scoring replies that were cut off.

The baseline Claude API loop in the Claude Cookbook's latency guide (Python) defines both exits. A reply `m` that hit the output limit or was refused ends the task and counts as wrong:

```python
if m.stop_reason in ("max_tokens", "refusal"):
    break
```

For replies with no `tool_use` blocks, the loop allows one reminder. It sets a `nudged` flag, appends a user message containing the reminder text, and calls the model again. If any further reply also contains no tool call, the task ends with nothing recorded. These are rules in the cookbook's own code, so Kenji adds the same checks to his loop.